**First time running this upgrade on Kubernetes. What do I type to move the server to the new release, and where?**

*It's self-hosted Claude Managed Agents, and the database backup is finished.*

Change to the top directory of the new release's extracted archive, where the copy of your server values file (`cma-server-values.yaml`) should already be, and run:

```bash
helm upgrade cma-server kubernetes/server/chart --namespace cma-server -f cma-server-values.yaml --wait
```

Check whether your deployment uses autoscaling. If it does, this usual command doesn't start servers that you stopped for the maintenance window, and you need the two steps for autoscaled servers to start them. For a database larger than a few gigabytes, add `--timeout 30m` so that Helm waits for the migration.